Marco, a data engineer, wants Claude Code to stop offering the permission mode where a classifier reviews its actions. Out of habit he typed a Boolean into `~/.claude/settings.json`, then paused to check what value the key expects.

The key is `disableAutoMode`, and its type is a string, not `true` or `false`. The value to write is `"disable"`. Claude Code leaves the key unset by default, so Marco has to add it himself:

```json
{
  "disableAutoMode": "disable"
}
```

His file already has a `permissions` object, and Claude Code accepts the key there too, as `permissions.disableAutoMode`:

```json
{
  "permissions": {
    "disableAutoMode": "disable"
  }
}
```

Either form removes auto mode from the `Shift+Tab` cycle, and sessions that would have started in auto mode start in `default`.